# Worked example: trying Claude Code plugins for a single session

Dana is building a Claude Code plugin in `./my-plugin` and wants to try it alongside two others: an archive on her disk and an archive that a teammate hosts at a URL. She wants none of them to carry over into later sessions.

She begins with her own plugin. `--plugin-dir` loads a plugin from a directory or a `.zip` archive, and it applies to the current session only.

```bash
claude --plugin-dir ./my-plugin
```

Each additional path gets its own copy of the flag. Had she kept several plugins in a folder of plugins, one `--plugin-dir` pointing at that folder could load them together.

```bash
claude --plugin-dir ./my-plugin --plugin-dir B.zip
```

The hosted archive calls for `--plugin-url`, which fetches a plugin `.zip` from a URL and likewise lasts for just this session. More URLs could be added by repeating the flag or by quoting a space-separated list as one value.

This trial has no use for the browser, so Dana adds `--no-chrome` to switch off Chrome browser integration for the session. She also passes `-n`, the short form of `--name`, so that the session shows a display name in `/resume` and in her terminal title.

```bash
claude --plugin-dir ./my-plugin --plugin-dir B.zip \
  --plugin-url https://example.com/plugin.zip \
  --no-chrome -n "plugin-trial"
```

Midway through, she can run `/rename` to change the name, which then shows on the prompt bar too. A named session can be reopened with `claude --resume <name>`.